# Lab notebook: first afternoon with an invoice-extraction eval

**13:10.** Our Claude-powered invoice extractor has no eval runner, so there is nothing to adapt. I started `/claude-api build-eval` from the Claude API skill. The coding agent copied `shared/evals/report/runner-scaffold.mjs` into the repo and wrote the three app-specific functions, `loadCases`, `runCase` and `gradeCase`.

**13:55.** This laptop has `bun` on PATH and no `node`. The scaffold runs under whichever of the two is available, so `bun` it is. Flags to remember: `--variant`, `--model`, `--reps`, `--timeout-s`.

**14:05.** First run stopped with exit code 2. The agent explained that this is expected: the scaffold has a harness-integrity gate, and it blocks the first run until a person approves the harness. The agent did not pass the approval flag, because that flag belongs to the user.

**14:20.** Read through the runner, then ran it once myself with `--approve-harness`. That recorded a sha covering the runner, any lockfile beside it or in the directory I ran it from, and the files listed in `_state.json.harness_paths`.

**15:30.** Baseline results are in. The report script lives under the skill's base directory, while the flow directory (the folder holding this eval's results) is relative to my project. Changing into the skill directory would break the second path, so the base directory gets written out in full. Template, with `bun` replacing `node`:

```bash
R="<base directory>/shared/evals/report"
B="$R/build-report.mjs"; [ -f "$B" ] || B="$R/build-report-lite.mjs"
bun "$B" .claude/hillclimb/<flow>/
```

`<base directory>` is the "Base directory for this skill" shown when the skill loaded. Opened `report.html` afterwards.